**Deployment target.** For MCP tunnels on Claude Platform (research preview), this is where the tunnel stack (cloudflared and the proxy) runs: a Kubernetes cluster, or a VM that has Docker and Docker Compose. You also need one or more Model Context Protocol (MCP) servers running in your private network, and a tunnel. The Claude Console, the API, and the Helm chart's setup hook during install can each create that tunnel.